**The `skillOverrides` setting**

`skillOverrides` is a Claude Code setting that controls a skill's visibility, and it started working in Claude Code 2.1.129 (May 6, 2026). It has three listed values. `off` hides the skill from the model and from `/`. `user-invocable-only` hides it from the model only. `name-only` collapses the skill's description.